To check from a shell that a Zoom UI Toolkit app's route is reachable, request its base URL and expect valid HTML:

```bash
curl -sS -i "$UI_TOOLKIT_BASE_URL"
```

To check the token endpoint, add `/api/token` and expect valid JSON:

```bash
curl -sS -i "$UI_TOOLKIT_BASE_URL/api/token"
```

These are the validation commands of the UI Toolkit 5-Minute Preflight Runbook, in the partner-built Zoom plugin of the anthropics/knowledge-work-plugins repository.